A task budget on the Claude API (beta, header `task-budgets-2026-03-13`) excludes tokens from before the current agentic turn, and that holds even when a compaction at the start of the turn summarizes them. The exclusion is narrower than it first sounds. Today it applies only to the budget carried across a server-side compaction. History from earlier turns that remains in the context is still counted by the countdown.